**Q: BWG Global Research plugin for Claude: how many tools, and what are the exact names?**

Nine. The BWG Global Research listing in the Claude Marketplace names these tools:

- `bwg_cancel_event_registration`
- `bwg_forward_schedule`
- `bwg_forward_schedule_changes`
- `bwg_my_registered_events`
- `bwg_register_event`
- `bwg_search_documents`
- `bwg_search_shared_custom_library`
- `fetch`
- `fetch_shared_custom_library`

Seven of the nine begin with the `bwg_` prefix. The two that do not are `fetch` and `fetch_shared_custom_library`. Together the tools back what BWG says the plugin offers investors: searching its Library, accessing its upcoming research schedule and getting added to upcoming forums, based on subscription entitlements.